**`app.registerTool` and plain-object input schemas**

`app.registerTool`, the function in `@modelcontextprotocol/ext-apps` that registers an app tool in an MCP App view, can't convert an `inputSchema` that is a plain object. That rules out JSON Schema and also this shape, which server tools take:

```ts
{ name: z.string() }
```

With such a value, the view answers `tools/list` with an error, and Claude can't see any of the view's other tools either. Pass a schema object from a schema library, such as zod 4.2 or later, or set the `onlisttools` and `oncalltool` handlers instead.